Every time Claude touches a README or a test file, Tomasz's endpoint check runs, even though the rule concerns only the Python files in `claims-api/routes/`. He wants it to ignore everything else.

A Claude Code hook runs on each action that matches it, and a hook with the matcher `Edit|Write` is matched by tool, so the script itself has to narrow things down. Build-phase hooks should be fast and scoped to the file that changed. A `case` statement on the edited path does this by exiting 0 for anything irrelevant:

```bash
file=$(jq -er '.tool_input.file_path')
case "$file" in
  */claims-api/routes/*.py) ;;                   # an endpoint, in the repo or a worktree
  *) exit 0 ;;                                   # not an endpoint
esac
```

Endpoint files fall through to the check, and all other files end the script at once. The leading `*/` lets the pattern match an endpoint file in the repo or in a worktree.